Client-sent events in Claude Managed Agents do not all appear on the stream the same way. The `processed_at` field, which records when processing finished, shows the difference.

| Event | How it appears on the stream |
|---|---|
| `user.message`, `user.interrupt` | Twice: queued with `processed_at` null, then processed with a timestamp |
| `user.define_outcome`, `user.custom_tool_result`, `user.tool_result` | Processed on receipt, echoed already timestamped |
| `user.interrupt` sent while the session is paused at its budget | Never, as it is accepted and ignored |